**Q: Are Vaults in Claude Managed Agents only for MCP OAuth? That's the impression I got.**

They cover more than that. Vaults are the credential storage of Managed Agents, and they hold MCP auth as well as API keys for CLIs and SDKs. Three credential types exist:

- `mcp_oauth`
- `static_bearer`
- `environment_variable`

The last type is the one to use when the agent calls a non-MCP API or CLI that needs a secret; the value is substituted at egress.

Vaults and credentials are in beta under the `managed-agents-2026-04-01` header. The SDK adds it automatically on `client.beta.vaults.*` calls.